**A colleague told me the S&P - Deterministic Retrieval plugin has tools for both CUSIP and ISIN lookups. True?**

Your colleague is right. Among the 22 tools that S&P - Deterministic Retrieval lists in the Claude marketplace, two are named for security identifiers: `get_cusip_from_identifiers` and `get_isin_from_identifiers`. CUSIP and ISIN each have a tool of their own, and both names use the `_from_identifiers` ending that most of the plugin's tools share. The plugin is built by Kensho and gives structured, API-driven access to S&P Global data.